The skill-creator tool guides people interactively through the process of making an Agent Skill, a folder of instructions, scripts and resources that an agent loads on demand. According to Anthropic, product managers, analysts and domain experts can use it to create and test their first skill in under 30 minutes. Anthropic cites this as part of a trend in which skill creation is expanding beyond engineers.